**So initiating-coverage can't run all five tasks end to end on one request, right?**

Correct. The initiating-coverage skill in Anthropic's financial-services repository does not support running its five tasks (company research, financial modeling, valuation analysis, chart generation and report assembly) automatically in sequence. Each task must be explicitly requested and verified. The skill lists four things this restriction ensures: quality control at each stage, the ability to review outputs before proceeding, flexibility to pause and resume the workflow, and clear verification of prerequisites. A user producing a full initiation report therefore asks for one task, receives its outputs, and then requests the next.